**Automating customer onboarding without a person's credential**

An onboarding pipeline that creates a Claude Platform user profile for each new end customer doesn't have to run under a human's credential, and it doesn't need an organization-wide role. Two roles are accepted for this kind of identity, developer and admin, and each can be granted at one of two levels, the organization or the workspace. These are the requirements for a service account credential that creates or manages user profiles, the `uprof_` records used to attribute requests.